**Q: I need to bulk-create a few hundred Zoom meetings in one day. My guess is that I should spread them over several hosts instead of using one. Am I on the right track?**

Yes. The Zoom plugin's rate limiting guide, in Anthropic's knowledge-work-plugins repository, says to distribute bulk meeting creation across multiple host users. The reason is Zoom's limit of 100 meeting/webinar create or update operations per day per user. According to the guide, that limit applies to all Meeting/Webinar IDs hosted by a specific user, so it is one count for the host rather than a fresh count for each meeting. The limit is separate from account-level rate limits and resets at 00:00 UTC.